**Tracing a subagent message to the call that spawned it (Python Agent SDK)**

A subagent is started by an `Agent` tool-use block, and its stored messages keep that block's id. In the Python Agent SDK the id appears on `SessionMessage` objects as `parent_tool_use_id`. A `None` value has two possible meanings: the message belongs to the main session, or it comes from an older session. For that reason `None` alone does not establish that a message came from the main session.

```python
from claude_agent_sdk import get_session_messages

messages = get_session_messages("550e8400-e29b-41d4-a716-446655440000")
from_subagents = [m for m in messages if m.parent_tool_use_id is not None]
```